An operator at a podcast-advertising network sees a session at its spending limit, with one ad placement awaiting her approval. Several scripts are paused. Her instinct is to approve first and raise the limit afterward.

That order can lose the scripts. In Claude Managed Agents with async tools (beta, header `managed-agents-2026-04-01`), the server can pause scripts when the agent has a lot of unread output. At the session budget cap, it ends those paused scripts once no call on that thread is running or waiting on the developer.

The safe sequence is:

1. Raise or remove the session budget.
2. Answer the waiting call.

The budget change must land before any open call on the thread gets a result. A call that is still running can finish first, so she should act promptly.